Marta restores old furniture and keeps a journal on her laptop about clients, jobs and the talks she has with suppliers. She wonders whether an AI assistant could use that journal without her retyping it into a chat each time.

One option is solstone, an open-source personal journal platform. Its connector is listed in the Claude marketplace at claude.com/marketplace/plugins/solstone, and it lets Claude work from a solstone journal: the people, the projects and the conversations, which are kept on the user's own computer. If Marta keeps her journal in solstone, she can open that listing and choose "Add to Claude". She will need the solstone journal on a Mac, Windows or Linux computer and solstone.me, a paid service that gives the journal an address Claude can reach. A setup guide on support.solstone.app also covers reaching the journal another way.